**Q: One of our webhook endpoints shows up as disabled when I list it with Anthropic's Terraform provider. I figured a `terraform apply` could switch it back on. Can it?**

No. Terraform does not change an endpoint's `state`. In the `anthropic_beta_organization_webhooks` data source of the Anthropic Terraform provider (`anthropics/anthropic`, in public beta), each entry in `items` has a read-only `state` attribute that says whether deliveries are sent to that webhook endpoint. Its value is either "disabled" or "enabled".

To enable an endpoint again after the API disables it, use the API. The same applies when you want to disable an endpoint yourself. If the API disabled it, the entry's `disabled_reason` attribute says why.